**Tracking progress across tasks and sessions**

Some agents need to follow their own progress over several tasks and sessions, yet holding all of that history in the active context window is what the developer wants to avoid. The answer is to have the agent take structured notes and save them in external storage that persists. This strategy is called memory, and developers building on Anthropic's API can adopt it through the first-party memory tool.